"How long do I leave the old key working?" A platform engineer at a logistics company has published a new inference credential and needs a revocation date for the change ticket. Dispatchers keep Claude Desktop open all day.

The company delivers credentials through a bootstrap server, a self-hosted HTTPS endpoint that returns each user's Claude Desktop configuration. For devices that are running, the engineer should allow at least one re-check interval plus the relaunch window. With the defaults, that is `configRecheckIntervalMinutes` (10 minutes) plus `relaunchEnforcementHours` (24 hours), so about a day.

In Claude Desktop 20.12914.0 or later, the relaunch can also wait for unfinished work or a locked keychain. On those versions, the previous credential should stay valid for about three days. Devices that are off need it until their next launch.